**Q: Am I right that the commerce-agents shopping agent on the Claude Agent SDK doesn't get the CLI's usual built-in tools, only its store tools and skills?**

You're right. The options built by `shopping_agent_sdk` mount no built-in tool besides `Skill`, the one that loads skills. The store tools come from `shopping_tools.py`, which registers every contract in `shopping_agent.tools.registry` except `load_skill`, descriptions and schemas included. Each call to one of them is executed through `ShoppingToolExecutor`, the same executor that the Messages API runtime in `runtime-messages-api` uses. The options allow-list those tool names under `permission_mode="dontAsk"`.